To let Claude see images that tools on remote Model Context Protocol (MCP) servers return, a developer using the Messages API has to turn on a beta of the MCP connector, announced by Anthropic on December 18, 2026. Turning it on takes a single MCP beta header, sent with no other MCP beta header beside it. The value to send is:

```
mcp-client-2026-11-21
```